Explainability score puts a number on Claude's explanations for its ticket routing decisions. Two things are evaluated: the quality of each explanation and its relevance. The scores come from human raters, who grade explanations on a scale. A range of 1–5 is one example, and on that scale the goal is an average of 4 or higher.